**Background-task model in the Anthropic Messages format**

In the Anthropic Messages format, Claude Code connected to an LLM gateway runs background tasks, such as session titles, on the main model. It switches to the default Haiku model when two conditions are both met: `ANTHROPIC_API_KEY` or `apiKeyHelper` supplies an Anthropic Console key, and `ANTHROPIC_AUTH_TOKEN` is unset. Neither choice applies if `ANTHROPIC_DEFAULT_HAIKU_MODEL` pins a model for background tasks.